To combine citations with Claude prompt caching, cache the documents that the citations point to, which are top-level document content blocks. The citation itself isn't a valid target, because it is a sub-content block, and caching works on the top-level block instead. A text block with nothing in it is also uncacheable. Empty text blocks and sub-content blocks are both exceptions to the rule that most request blocks can be cached.